**Worked example: reading the first annual invoice on a Claude Pro plan**

Priya has a Claude Pro plan with monthly billing. On March 10, partway through a month that she has already paid for, she switches the plan to annual billing and clicks "Confirm subscription." Here is what follows for her account.

*Billing period.* Her subscription becomes annual right away, on March 10. The switch is not held until the end of the month she paid for.

*Unused time.* Some days were left on her monthly subscription when she switched. That remaining time is credited to her first annual invoice. The credit is automatic, so Priya does not have to request it.

*The invoice.* When Priya opens the first annual invoice, she finds the credit on its own line. Claude Pro shows the credit for unused monthly time as a separate line item, which lets her see how much the leftover time was worth.

*Next billing date.* The next bill is set for one year from the date of the switch. Because Priya switched on March 10, her next billing date is March 10 of the following year. The day on which her monthly plan used to renew plays no part in this calculation, since the year is counted from the day she changed to annual billing.